Sandboxed execution environments per agent make up the Enterprise tier for resource boundaries in Anthropic's guide "Zero Trust for AI agents". Enterprise is the level that the guide says most organizations with significant deployments should target. The implementation has three parts: agents run in containers with restricted capabilities, the containers use runtimes like gVisor that provide additional syscall filtering, and both mounted volumes and network access are limited.